Streaming refusals that occur partway through a Claude API stream carry a charge. A streaming refusal is a response stopped by a safety classifier for a possible policy violation. When it happens after output has begun, two things are billed: the request's input and the output produced up to the stop. This rule covers the partway case, and a refusal before any output is covered separately under refusals and fallback pricing.